**Q: Minimal Python example of an agent environment locked to a single host?**

Here is one for Claude Managed Agents (beta), using the Python SDK to create a cloud environment with `limited` networking:

```python
environment = client.beta.environments.create(
    name="support-agent",
    config={
        "type": "cloud",
        "networking": {
            "type": "limited",
            "allowed_hosts": ["help.example.com"],
        },
    },
)
```

It fits a support agent that reads a customer's ticket, looks up the order, reads your help center and drafts a reply. The single entry, `help.example.com`, is the help center, listed so that the agent can read it with `web_fetch`. The order lookup has no entry because your own application runs it, so it needs no host.